Coaches at a running club receive weekly training plans from a PHP service whose Claude provider cannot switch models on its own servers after a refusal. The developer has begun sketching a wrapper class that spots a declined request and sends it again to another model.

The Anthropic PHP SDK already ships that logic as `RefusalFallbackMiddleware`, in the `Anthropic\Lib\Middleware` namespace. It is the client-side substitute for the Claude API's beta server-side `fallbacks` parameter, meant for providers without server-side support. With it in place, the SDK retries `->beta->messages` calls on the developer's behalf.

The client is given this option, with the model written as that provider's model ID:

```php
requestOptions: ['middleware' => [new RefusalFallbackMiddleware([['model' => 'claude-opus-4-8']])]]
```

Each conversation also passes one `new BetaFallbackState()` as `requestOptions: ['fallbackState' => $state]`. Two clients are exceptions: on `MantleClient` and `Foundry\Client`, the developer writes the retry.